Sofia, a technically minded growth engineer at a subscription-box company, wonders how Claude is supposed to find the right advertising operation, know what inputs it expects, and tell apart an action that only looks at data from one that changes something.

The Adspirer Social Ads plugin for Claude, made by Adspirer, has a skill for this step: `adspirer-social-ads-tools`. It discovers and calls Meta and TikTok advertising tools through the Adspirer Social Ads connection. It is meant to be used before tool calls, for three purposes: checking schemas (the expected shape of a tool's inputs), choosing read or write operations, and handling errors.

For Sofia, this is the skill that concerns the mechanics of calling tools, while the plugin's other five skills cover planning, creative, optimization, performance analysis and campaign launches.